Imagine a PHP service whose Claude Managed Agents coding agent has a standard tool list, and one job calls for a different list. The agent object is the usual home of `tools`, as it is of `model` and `system`, but a one-time change does not have to be made there. When the job's session is created with `$client->beta->sessions->create`, the `agent` argument can carry replacement values that apply for that session only. This variant of the argument is called `agent_with_overrides`, and it works for any of the three settings.